**Writing `routes` correctly**

`routes` in the MCP tunnel proxy configuration (Claude Platform, research preview) has the type `map[string]string`: a flat map, not a list. Each key is a subdomain or full hostname, and each value is an upstream URL of exactly the form `scheme://host:port`.

```yaml
routes:
  wiki: http://10.0.0.5:8080
  search: http://10.0.0.6:9000
```

The port is mandatory in every value. Bare keys like these also require `tunnel_domain` to be set.